# How Claude Code recovers from a rejected beta value behind an LLM gateway

An LLM gateway is a proxy between Claude Code and the upstream model provider. Claude Code announces beta capabilities through values in the `anthropic-beta` request header, and an upstream may refuse one of them. When a `400` rejects by name a value that Claude Code's beta-value retry covers, Claude Code sends the request once more without that value and leaves it out of later requests. Most of the covered values require Claude Code v2.1.314 or later.

The retry depends on the error message. The gateway needs no change if its `400` names the value in one of two forms: the API's `Unexpected value(s)` sentence listing the value for the `anthropic-beta` header, or the token `capability_rejected: beta_header:` followed by the value.

How long the omission lasts depends on what was rejected:

| Rejected | Omitted from | Until |
| :- | :- | :- |
| The advisor tool type or the advisor's beta value | Requests to the same base URL, with `/advisor` unavailable | Claude Code exits |
| `output_config.effort` or its beta value | Requests for the same model | Claude Code exits |
| `context_management` or another value the retry by name covers | Requests in the same conversation | The conversation ends or Claude Code rebuilds its prompt, such as when the main conversation compacts |

The last row widens when the error message opens with the API's own sentence for the rejection, such as `Unexpected value(s)`, or carries a `beta_header:` token. New conversations on the model that the rejected request named then omit the value as well, including after `/clear`, until Claude Code exits.